Dividing character counts by a rough constant is how a résumé screening tool currently guesses the size of each batch it sends to Claude. The guesses drift, and the team never learns how far off they were.

The Claude API covers both ends of this problem. Before sending, the token counting API estimates a request's tokens, so the tool can check whether a batch fits the context window, the total text the model can reference while responding, and split the batch if it doesn't. After sending, every response reports what the request consumed in its `usage` field, so the tool can log actual consumption. If the team uses prompt caching, the input count in `usage` is split across `input_tokens`, `cache_read_input_tokens`, and `cache_creation_input_tokens`, and all three count toward the window.